**One API call per chunk to build summaries**

Summarizing a document chunk for search takes a single request through the Anthropic Python SDK, with the summarization prompt sent as the only user message:

```python
response = client.messages.create(
    model="claude-haiku-5-5",
    max_tokens=1024,
    messages=[{"role": "user", "content": prompt}],
)
summary = get_text(response).strip()
```

Here `prompt` contains the chunk to be summarized, the model is `claude-haiku-5-5`, and output is capped at 1024 tokens. These lines are repeated for every chunk inside `generate_summaries(input_file, output_file)`, the function that prepares summaries in Anthropic's Claude Cookbook guide to retrieval augmented generation, published July 2, 2024.